The host, in the Model Context Protocol (MCP), is the application that users interact with. Claude.ai is one example, and an IDE is another. A host has two jobs: it manages the overall user experience, and it coordinates multiple MCP clients. The clients are a different thing from the host. They are the protocol-level components that enable connections to MCP servers.